**`SubagentHandback` and Claude Code hooks**

`SubagentHandback` is a tool that Claude Code provides in auto mode. On Claude Code v2.1.271 or later, a subagent that runs with it delivers its report through the tool instead of returning the report as text. As a result, the `content` field of the `completed` result from the `Agent` tool holds only a short note about the hand-back. A hook can still read the report: match a `PreToolUse` or `PostToolUse` hook on `SubagentHandback` and take the text from `tool_input.message`.